**How does Claude find out which sequences, call lists and senders exist in my Common Room workspace?**

The contact-actions skill has it call commonroom_list_action_destinations for the chosen action, with one of three kinds. `kind: provider` lists the connected providers, and for a CRM export the provider ID is itself the destination. `kind: destination` lists that provider's sequences, campaigns or call lists. `kind: sender` lists who can send. One detail matters for Gong, HubSpot, Outreach and Zoom Engage: the sender should be passed when listing destinations, so that personal flows and sequences show up in the results.